A developer who wants more verbose SDK logs of Claude API requests and responses should first check the language. Python, TypeScript and Java can enable that logging from the shell environment, while Go, Ruby, C# and PHP ignore the setting. Where it works, the `debug` level produces more output than the `info` level. Both levels are values of one variable, `ANTHROPIC_LOG`:

```bash
export ANTHROPIC_LOG=debug
```